A token budget plus an open invitation to escalate obstacles helped teams at DoorDash feel safer rethinking their work with AI. The teams were asked to tell cross-functional leadership what was holding them back beyond generating code. Without that empowerment, people bound by the processes of their ordinary job tended to give up pretty quickly. Both observations came from co-founder Andy Fang during his Office Hours conversation with Boris Cherny of Anthropic.